An online shop's operations lead spots an agent session with a misleading name. He has a terminal open and wants a single command to fix it, with no script or SDK.

A curl call to Update Session, the beta Managed Agents endpoint of the Claude API, renames the session. He puts the session's ID in `SESSION_ID` and his API key in `ANTHROPIC_API_KEY`, then sends the new `title` in the JSON body:

```bash
curl https://api.anthropic.com/v1/sessions/$SESSION_ID \
    -H 'Content-Type: application/json' \
    -H 'anthropic-version: 2026-10-21' \
    -H 'anthropic-beta: managed-agents-2026-04-01' \
    -H "Authorization: Bearer $ANTHROPIC_API_KEY" \
    -d '{
          "title": "Order #1234 inquiry"
        }'
```

The request is a `POST` to `/v1/sessions/{session_id}`, and the title can be 1 to 500 characters long. The body omits `budget` and `metadata`, so both are preserved. A successful call returns HTTP 200 with the session object showing the new title.